**Create key: making an Admin API key for Claude Desktop**

The **Create key** button under **Organization settings > API** on claude.ai issues the Admin API key used to manage a Claude Desktop deployment's configuration. The Primary Owner does this:

1. Sign in at claude.ai and switch to the Claude Desktop deployment's organization.
2. Open **Organization settings > API** and click **Create key**.
3. Give the key a name and select its scopes: `read:desktop_config` for reading, `write:desktop_config` for replacing.
4. Copy the key right away, because it can't be viewed again.